The project board for a home-care visit-notes app has two cards: "HIPAA readiness on the Claude API," already done, and "get Anthropic to store nothing," still open and marked as a blocker. The lead developer wonders whether patient notes can flow before the second card closes.

The second card describes zero data retention (ZDR), and the app does not need it. HIPAA-ready API access is designed as an alternative to ZDR for organizations that handle protected health information (PHI). With HIPAA readiness enabled, the organization gets access to supported API features while the privacy and security protections that HIPAA requires are maintained.

The card can be removed. What remains is checking that each feature carrying PHI is marked HIPAA eligible in the feature eligibility table, since coverage extends to supported features only.